**Publishing a formatting instruction from a Python server**

Tomás, a developer at a small publishing house, has an instruction that rewrites manuscripts in Markdown. It sits in a string constant inside his Python Model Context Protocol (MCP) server, built with FastMCP, and the applications that connect to the server have no way to request it.

He needs to define it as an MCP prompt, a pre-built set of messages that clients can request and send to Claude. In FastMCP, he does this by decorating a function with `@mcp.prompt`, passing a `name` and a `description`, and having the function return `list[base.Message]`:

```python
@mcp.prompt(
    name="format",
    description="Rewrites the contents of a document in Markdown format",
)
def format_document(
    doc_id: str = Field(description="Id of the document to format"),
) -> list[base.Message]:
    # Return a list of messages
```

The `base` module comes from `from mcp.server.fastmcp.prompts import base`.